Starting servers, running test suites and running linters are chores that can get redone whenever a long task moves into a fresh context window. To prevent that repeated work with current Claude models (including Claude 4.6 and later models and Claude Haiku 4.5), prompt Claude to capture those steps in a script that handles them gracefully. A coding agent that resumes in a new window can then run one file. This convenience tool is a setup script, and `init.sh` is a sample name for it.